# How to Report Metrics in the On-Call Kit's Weekly Handoff

Teams using Anthropic's On-Call Kit (`anthropics/oncall-kit`), which has Claude investigate alerts and post diagnoses for humans to act on, produce a handoff every week. The instructions for it live in `skills/handoff/`; a skill is a markdown file telling Claude how to do one job. According to the kit's `eval/replay.md`, two of the weekly operational metrics appear in this handoff.

1. **Start from the paging audit trail.** This trail, set up by rule 3a of the kit's CLAUDE.md, is the raw data for on-call health.
2. **Fill in the on-call health section.** Report incidents and pages compared week over week, separate business-hours figures from off-hours figures, and include false pages. Every weekly handoff is required to contain this section, which is why the measurement costs nothing extra.
3. **Review the week's diagnoses for verification.** For each one that a human acted on, look for a recorded check: a clicked evidence link, pushback, or an independent check noted in the thread.
4. **Work out the rubber-stamp fraction.** It is the share of the week's diagnoses that were acted on with none of those verification steps on record.
5. **Trend that fraction next to false pages** in the handoff.

The rubber-stamp figure earns its place for a specific reason. `eval/replay.md` states that accepting without verifying is what humans do by default when faced with a confident, well-formatted diagnosis. It describes this number as "the only early warning that the team has stopped cross-examining."